**A cost report that leaves out some Claude API traffic**

Suppose a finance report built on Anthropic's Admin API shows token consumption in `usage_report/messages` that has no matching charge in `cost_report`. One cause is Priority Tier traffic. Its billing model differs, and its costs are always absent from the cost endpoint, whatever date range is requested. The usage endpoint can still track that traffic, but only as usage. A dollar total summed from `cost_report` therefore excludes Priority Tier costs.